Record a skill, the screen-recording feature in Claude Cowork, removes the need for the user to author anything by hand. The user writes no skill file and no prompt. Instead, they record their screen while walking Claude through a task, and Claude builds the skill from that recording. The result repeats the user's steps and is something Claude can run again.